**Getting MCP traffic to flow through an Anthropic tunnel**

Two conditions must hold before MCP traffic from Anthropic passes through a tunnel to a server in a private network. First, the host in the MCP server's URL has to be a subdomain of the tunnel's `domain`, since that is how URLs are routed to a tunnel. Second, the tunnel needs a certificate; without one, it refuses MCP traffic. In the Anthropic Terraform provider (`anthropics/anthropic`), the certificate is called `anthropic_beta_tunnel_certificate`.